A poison pill, or a MAC clause that references a specific earnings target, can surface while Claude is filling in a review grid of contracts. The prescribed response has two parts: make a note of the issue, then suggest that the document in question go through `diligence-issue-extraction`, the skill that finds issues. This guidance comes from `tabular-review`, the data-point extraction skill of the corporate-legal plugin in Anthropic's claude-for-legal repository.